**Questions and answers: how much to tell Claude in Claude Code**

*Should I explain my project's structure before asking for work?*
Usually not. Claude opens each task by reading the code and discovers the layout, conventions, test framework and component patterns itself. Spend your words on what the repo can't reveal, for instance a decision made in a meeting, a deploy process known to one colleague, or an environment variable that integration tests require. Facts that Claude would have to dig up again every session are also worth recording.

*Will adding `think step by step` make Claude reason harder?*
Only slightly. That phrase and `be thorough` are plain prompt text, and Claude Code gives them no keyword status. They can nudge Claude inside its effort setting but not beyond it. The effort level is the main control for how hard Claude thinks.

*Is a vague prompt always a mistake?*
No. When the aim is to explore rather than to fix a specific problem, `what would you improve in this file?` is a perfectly good prompt. You accept the trade-off of steering a little more as the conversation goes on.

*Claude interviewed me about a feature and wrote `SPEC.md`. Do I keep building in that conversation?*
Start a fresh session instead. The build then begins with a clean context, and `SPEC.md` supplies a written definition of done. Hold on to the file afterward, since you will point the reviewer at that same spec when the work is checked.